At most 20 items come back per page when a list operation in the memory store API on Amazon Bedrock is asked to include the text of each memory. A store with more than 20 memories therefore takes several pages to read in that mode. The setting that requests the text, and that brings this page limit in the beta Managed Agents API, is the `view` query parameter with the value `full`, as opposed to the list default of `basic`.